A repository of Claude plugins hosted on GitHub or GitHub Enterprise, or hosted publicly on GitLab or Bitbucket, can be added by an individual user as a plugin marketplace through Add > Add marketplace on the plugins page in claude.ai or the Claude desktop app. The case differs when an organization distributes plugins out of its own repositories: members receive those by way of organization settings rather than by adding the marketplace themselves.